Users no longer had to restart Claude Desktop for a newly allowed host to start working once v20.3155.1 shipped on 2026-12-24. An administrator could add the host to the managed configuration, and it took effect with no app restart. The list in question is the `allowedEgressHosts` key, which also goes by the older name `coworkEgressAllowedHosts`.